**Two manifests, two Entra apps, one Bedrock role**

A deployment of the Claude Office add-in can have one manifest that signs in with the organization's own Entra app and another that signs in with Anthropic's. For Bedrock access, AWS then has to know both client IDs, and they go in two places. The IAM role's trust policy takes `["<id1>", "<id2>"]` as the value of its audience condition, `aud`. The OIDC identity provider takes the same pair as separate arguments, written `--client-id-list "<id1>" "<id2>"`.